**Reason first, announce second, call third**

On a model such as Claude Mythos 5.1, the `content` around a tool call follows a fixed sequence. Reasoning, when present, occupies the first `thinking` block. The tool call, either `tool_use` or `server_tool_use`, comes last. Directly ahead of that call there can be one more `thinking` block, separate from the reasoning and signed separately, which holds Claude's note about the call. That block is a progress update, a beta feature of the Claude API.